During a late-night incident, Nikolai has only a terminal and needs to stop Claude spans from reaching an overloaded collector. He doesn't want to write a program for one change.

A single curl command reaches the Claude API's beta Update a Telemetry Destination endpoint, which edits an organization's OpenTelemetry export target. The request posts a JSON body with `-d` to the destination's URL, where `$DESTINATION_ID` holds its `tdst_...` ID. It carries a JSON content type, a version header, and the API key as a bearer token:

```bash
curl https://api.anthropic.com/v1/organizations/telemetry_destinations/$DESTINATION_ID \
    -H 'Content-Type: application/json' \
    -H 'anthropic-version: 2026-10-21' \
    -H "Authorization: Bearer $ANTHROPIC_API_KEY" \
    -d '{"state": {"type": "disabled"}}'
```

The `anthropic-version` and `anthropic-beta` headers are optional for this endpoint. The body needs at least one field, and spans produced while the destination is disabled aren't delivered later.